A product designer asks Claude in a Slack channel to find a mockup stored in her own drive. She has never had Claude reach into her files from a channel before and wonders whether it will simply go ahead.

With Claude Tag (beta), it does not go ahead unasked the first time. Anthropic's changelog entry of September 24, 2026 describes the sequence for personal connectors, meaning a user's own links to things like a calendar, a drive, or CRM accounts: "When a request of yours needs one of your connectors, Claude asks you the first time, then uses it in the thread." For the designer, the trigger is a request of hers that needs the drive. Claude Tag asks her on that first occasion, and it then uses the connector in the Slack thread.